**Where does `toFile` come from, and what order are the arguments?**

*Looked for it on the client object, no luck. Anthropic TypeScript SDK.*

Import it by name from `@anthropic-ai/sdk`, next to the default `Anthropic` export. The arguments run data, file name, then an options object holding `type`, and the call needs `await`.

```typescript
import fs from "node:fs";
import Anthropic, { toFile } from "@anthropic-ai/sdk";

const client = new Anthropic();

const fromMemory = await toFile(Buffer.from("my bytes"), "file", { type: "text/plain" });
const fromDisk = await toFile(fs.createReadStream("/path/to/file"), undefined, {
  type: "application/json"
});

await client.files.upload({ file: fromMemory });
await client.files.upload({ file: fromDisk });
```

A `Uint8Array` can replace the `Buffer` with no other change. For the Node read stream, the name position is filled with `undefined`.